**What does "holding" a wait call mean?** *I assumed every tool call from Claude had to be answered instantly.*

One case is different. With async tools on the Claude Messages API, you declare a wait tool (type `wait_20261101`, name `wait`). When a response calls `wait` alone and one of your calls is still running, the loop holds that wait call, meaning it leaves the call unanswered for now.

The hold ends when a running call finishes or the time limit passes. At that point, send the answer to the wait call together with any late results, the final results of background calls, in one message.

If no call is running, there is nothing to hold for, so the wait call gets its answer right away.